A finished HTML page that reuses the owner's own photos, prices and colors is the output described in one Claude marketplace listing. To produce it, the listing says, Claude views the existing page in a real browser and then builds a new version from what it sees. This is the description given for the plugin named Website Redesign & Landing Page Design.